**Federation credentials and the Claude Code server-managed settings fetch**

Federation credentials (Workload Identity Federation) are not used by the request that Claude Code makes to fetch server-managed settings, the organization configuration delivered from Anthropic's servers on Claude for Teams and Claude for Enterprise plans. An organization that authenticates with federation should deliver its policy through endpoint-managed settings, which reach devices via MDM configuration profiles, registry policies, or managed settings files.